**Q: Where's the refund button for a paid Claude plan?**

Refund requests go through the support messenger, and they apply to payments that Anthropic's Terms of Service define as refundable. The steps are:

1. Log in to Claude and click your initials or name in the lower left corner.
2. Select "Help," then "Get help."
3. Open the messenger on the right side of the window.
4. Click "Send us a message."
5. Click "Accept," then choose "Claude Refund Request."
6. Select your refund reason.
7. Follow the prompts, which check whether you are eligible.
8. If you are eligible, stay in the messenger to cancel the plan and get the refund.